**Is there a quick guided exercise for getting Claude to write a marketing brief? I only have messy notes and not much time.**

Yes. Claude Academy has a use case called "Build a campaign brief", a marketing workflow that runs in Claude Cowork and takes about 10 minutes. You start with rough strategy notes and finish with two things: a formatted campaign brief and a short deck for walking your team through the plan at kickoff. The setup is to put your notes, brief template and brand guidelines in one folder, give Claude access to that folder in the Claude desktop app, and paste one prompt that asks for both deliverables.